Gateway model discovery, enabled with `CLAUDE_CODE_ENABLE_GATEWAY_MODEL_DISCOVERY=1`, makes Claude Code query your organization's LLM gateway (the proxy in front of the model provider) for its model list at startup. From that list, Claude Code adds the IDs containing `claude` or `anthropic` to the `/model` picker. The exception is when a `modelPicker` lineup replaces the built-in options, in which case those IDs aren't added. Discovery skips models with other names, and you add those as a custom model option.